**Q: binder-gauntlet pass marks for a re-predicted complex? And does the pAE cutoff hold for Boltz or Chai?**

The binder-gauntlet skill in Anthropic's anthropics/life-sciences repository cites these literature pass marks for re-predicted binder–target complexes:

- Interface pAE (predicted aligned error, a confidence measure): < 10.
- DockQ (agreement with the designed pose): ≥ 0.49 is "medium" and ≥ 0.23 is "acceptable".
- Binder Cα RMSD to the design: ≲ 2 Å.

The pAE mark does not carry over to Boltz or Chai. According to the skill, pAE < 10 is calibrated for AF2 initial-guess. For any other predictor, Claude is told to report the value beside the values obtained for the positive and negative controls, rather than apply 10 as a pass line.